**Finding out what each effort level costs and delivers**

To learn whether `medium` does a job as well as `high`, a developer needs pass rate and mean cost for both on identical work. That means sending the same sample requests through the Claude API once per level, holding the model fixed, and altering no byte other than the value of `output_config.effort`. Any further difference would leave the cause of a changed result unclear. The procedure is known as an effort sweep.